**Clean install of scvi-tools**

A clean install is the three-step procedure that the scvi-tools environment setup reference in the bio-research plugin (GitHub repository anthropics/knowledge-work-plugins) recommends if upgrading scvi-tools causes issues. It first uninstalls the package, then purges the pip cache, and finally installs scvi-tools again. The reference gives the commands in this order:

```bash
pip uninstall scvi-tools
pip cache purge
pip install scvi-tools
```